An in-house lawyer has a long log of withheld documents due for production on Friday and wants the easy entries sorted before she spends her own hours on it. The privilege-log-review skill in the litigation-legal plugin, part of Anthropic's claude-for-legal GitHub repository, is built for this first pass. It makes the obvious privilege calls and flags the hard ones for attorney review, and it does not make close calls itself.

She invokes it with a log file or a document set as the argument:

```
/privilege-log-review [log file, or document set]
```

The skill is also meant for plain requests such as "review the privilege log", "priv log" or "check privilege on these docs", and for any log that needs a QA pass before production. The entries that require judgment come back to her flagged.